The email-sequence skill in Anthropic's Marketing plugin contains templates for eight types of email sequence: onboarding, lead nurture, re-engagement, win-back, product launch, event follow-up, upgrade/upsell and educational drip. Each template gives a range for the number of emails, a time span and an ordered list of email themes. The skill tells Claude to treat them as starting frameworks and to adapt their length and content to the user's goal and audience.